**Diffing consecutive requests, minus the new turns**

Take request two, strip the turns it added, and compare the rest with request one. Repeat for each pair in the conversation. Pick a conversation with a compaction or a tool change, because plain turns don't exercise that code. This is the method for a developer who has only a hunch that reasoning is being invalidated on a model like `claude-haiku-5-5`, and no Claude Code: the differences show where to look for thinking blocks failing the Claude API's prefix check.